Four times a day, a greenhouse controller asks the Claude API for an irrigation plan, attaching the same thick crop-care reference each time. The grower's developer tried both storage durations on offer, and every run still processed the reference from scratch.

Prompt caching provides two lifetimes, the default 5-minute TTL and `"ttl": "1h"`. Both count from the start of the last request that wrote or read the entry. With several hours between runs, either entry is gone before the next request begins, so neither TTL helps directly.

Two options remain for gaps over an hour. The developer can re-warm the cache on a schedule, known as cache pre-warming, so that an entry exists when the real request arrives. The alternative is to accept the cold miss. Paying the 2× write for a 1-hour entry that expires unread brings no return.